# Questions and Answers: Browser Toolset State in the Claude Messages API

These answers concern the `browser_state` block, which a caller places in a non-error `tool_result` answering a browser toolset member call. Its `tabs` array lists every open tab, and its `state_changes` array lists side effects of the call.

**Which kinds of change can be reported?**
Four: `tab_opened`, `download_started`, `download_completed` and `download_failed`. One concerns tabs and three concern file downloads.

**A call failed after opening a tab. Should the next result include a `tab_opened` for it?**
No. There is no deferred `tab_opened` for a tab opened during a failed call. The tab just appears among the `tabs` of the next result, since that array is a complete inventory.

**A file started and finished downloading in a single call. Are both changes sent?**
Only `download_completed` is sent. Each result allows at most one state change for a given `download_id`, and a completion needs no earlier `download_started` when the download finished during the call that began it.

**How is a completion matched to a download that began in an earlier call?**
By its identifier. The `download_completed` entry repeats the `download_id` used in the `download_started` entry.

**What does a `download_completed` entry contain?**
It has `download_id` and `url`, and optionally `size_bytes` (the size of the finished download, minimum 0) and `path`.

```json
{"type": "download_completed", "download_id": "report-7",
 "url": "https://example.com/report.pdf", "size_bytes": 48211}
```

**When is `path` included?**
The `path` is the location on the executor's filesystem where the file was saved. It appears only if another tool in the same environment is able to read the file at that location; otherwise it is left out, as in the entry above.